**Decision guide: lists, activities or workflows in Metal**

The Claude marketplace on claude.com includes Metal, whose tagline reads "Access your deal intelligence". With it, users search their firm's companies, deals, documents, people, activities, lists and workflows from Claude. This guide covers the last three of those record types and the tools that Metal's listing names for each.

**If the question is about a list,** three tools apply. `list_lists` is named for lists in the plural, `get_list` for a single list, and `get_list_entries` for the entries of a list.

**If the question is about activities,** there are two tools. `get_activities` is the plural form and `get_activity` is the singular form.

**If the question is about which workflows exist,** the relevant names are `list_workflows` and `get_workflow`.

**If the question is about runs of a workflow,** Metal lists a separate pair, `list_workflow_runs` and `get_workflow_run`.

**If the goal is to start a workflow,** the tool is `run_workflow`. Metal's description qualifies this use: it speaks of running approved workflows.

Across these three record types the listing names ten tools: three for lists, two for activities and five for workflows. Nine of the ten begin with `list_` or `get_`, and `run_workflow` is the only one that begins with `run_`.